**Claude telemetry destinations**

A telemetry destination is an OTLP/HTTP endpoint plus headers, registered in your organization, to which the Claude API exports its own OpenTelemetry spans. It exposes work that SDK spans can't see because they stop at the network boundary: model runs, server tools, compactions and Managed Agents turns. An organization may register up to 10, and each is scoped to all or some workspaces. No code changes are required, and every client in the organization is covered whether or not it uses an SDK. API spans are in beta and available on the Claude API only.